**`.claude/settings.local.json` for personal `claudeMdExcludes` entries**

`.claude/settings.local.json` is the Claude Code settings file to use when `claudeMdExcludes` patterns, which stop matching CLAUDE.md files from loading, should apply only to you. How the file gets ignored by git depends on how it came to exist. When Claude Code saves a setting there, it adds the file to your global gitignore. When you create the file by hand, you need to add it to your gitignore yourself.